**`system.message` and the agent's `system` field**

A `system.message` event adds to the system context of a Claude Managed Agents (beta) session. On a supported model, the server appends the event's content as a `role: "system"` turn. The top-level system prompt stays in place, because the event does not replace it. That prompt is set by the `system` field on the agent definition, written `System` in the C# and Go SDKs and `system_` in the Ruby SDK.